# Briefing: Canva Design Skills - Automations.app

**What it is.** Canva Design Skills - Automations.app is a plugin listed in the Claude marketplace. Its maker, Automations.app, packages twelve independent workflows for design work in Canva. Together they cover briefs, brand kits, social assets, ads, presentations, templates, accessibility and export. Each workflow is a skill with its own name.

**Developer tier.** The marketplace listing shows the developer tier as Verified. On the Claude marketplace, Verified plugins come from developers whose identity Anthropic has verified, so the label is a statement about who the developer is.

**A skill for before the design exists.** `canva-design-brief` does its work ahead of the build. It clarifies three things before a Canva design is made: the audience, the objective and the deliverables. In plain terms, those are who the design is for, what it should achieve and what has to be produced.

**A skill for an existing design.** `canva-design-review` examines a Canva design and responds with feedback. The marketplace listing describes that feedback as "specific, prioritized and actionable."

**How the two relate.** The brief skill applies before building, while the review skill needs a design to look at. They are two of the twelve workflows in the plugin, and Automations.app describes all twelve as independent.